A freelancer is finishing a video workout app for a fitness coach. The calls go out to the video library, but she has not yet worked out how the screen should learn that something has happened in the session.

The Zoom Video SDK React Native wrapper handles this through events. As the partner-built Zoom plugin for Claude describes it, `useSdkEventListener` together with `EventType` powers event-driven state updates, meaning the app changes its state in response to events from the SDK.

Those two names are what she should look to for the missing half of her code. In the plugin's usage pattern, the app calls a helper API, handles the event callback, and then updates the UI or store. The plugin also advises centralizing event handling logic.